# Decision guide: which way to start building an MCP App for Claude

An MCP App is interactive UI that your MCP server shows inside a Claude conversation, built with the MCP Apps SDK. The best starting point depends on what you already have.

**You want the smallest possible first app.** Follow the guide "Add an interactive UI to your MCP server" in the Claude docs. It attaches an MCP App with a single tool to the quickstart server from those docs, in plain JavaScript and without a build step.

**You want to read working code in a familiar framework.** Browse the examples in the modelcontextprotocol/ext-apps repository. They cover React, Vue, Svelte, vanilla JS, and more.

**You work with an AI coding agent.** Use the MCP Apps skills, which lead the agent through MCP App development. They live in the `plugins/mcp-apps` folder of modelcontextprotocol/ext-apps and run in any agent that supports the Agent Skills standard. Claude Code is one such agent, and there the skills install as a plugin with two commands:

```text
/plugin marketplace add modelcontextprotocol/ext-apps
/plugin install mcp-apps@mcp-apps
```

With the plugin installed, ask the agent to "Create an MCP App" or "Add a UI to my MCP tool".

**You already have an app on the OpenAI Apps SDK.** Migrate it to the MCP Apps SDK by either of two routes. You can work through the MCP Apps migration reference yourself, or you can hand the job to the MCP Apps skills by telling your agent to "Convert my OpenAI App to an MCP App" or "Migrate from OpenAI Apps SDK".